**Why a fallback timestamp can win an election it should lose**

Consider two copies of an MCP App widget in a Claude conversation, where the larger key counts as newer and stays live. One holds a server `createdAt` stamped by a tool call hours earlier. The other timed out waiting for its server key and took a client-side `Date.now()`. The fresh client number always exceeds the old server number, so the copy that fell back would be treated as live regardless of its true age. The fix is to label each key with its origin, server or client, and skip any comparison across the two; the label is `keySource`.